**Rerunning a Claude Code web search without inaccessible sites**

During a web search in Claude Code, the API can respond that certain domains are not accessible, and the error names those domains. Note which sites appear, then tell Claude to repeat the search while leaving them out. The error that prompts this second search contains the words `The following domains are not accessible to our user agent`.